`Mail.Read` is an example of a Microsoft permission whose removal may not stop the related tool in Claude's Microsoft 365 connector. After a Microsoft Entra administrator revokes it, Outlook search can keep working through `Mail.ReadWrite`. The general rule is that another permission can cover the same tool, so check for that overlap before revoking any permission the tenant approved for the connector.